The prompt cache on the Claude API is not shared between requests that are sent at the same moment. This matters for concurrent subagents, the separate requests that a main agent launches together to work on independent subtasks. Even when such requests begin with identical content, an estimate of their latency or cost should not assume that one of them benefits from another's caching.